# Design note: keeping a person in control of MCP tool use

**Scope.** This note covers an application that connects a language model to tools over Model Context Protocol (MCP) version 2026-07-28.

**Interaction model.** MCP tools are model-controlled by design: the model can find and invoke them automatically from context and the user's prompts. The protocol leaves the interface pattern to the implementation and requires no particular one. It does say that a human able to deny invocations SHOULD always be in the loop, for trust, safety and security.

**Interface.** The application follows the three SHOULD-level recommendations:

- A view makes clear which tools are exposed to the AI model.
- A clear visual indicator appears when a tool is invoked.
- A confirmation prompt is shown to the user for operations.

**Display data.** Tool entries returned by a `tools/list` request can supply material for that view. The specification's sample entry has the `name` `get_weather`, the `title` "Weather Information Provider", and the `description` "Get current weather information for a location". Its `icons` array holds items with `src`, `mimeType` and `sizes`. Its `inputSchema` describes an object whose required `location` property is a string.

**Lost responses.** When the reply to a `tools/call` request never arrives, the application can't assume that nothing happened. The tool may already have run, and a second call can repeat its effects. For tools from trusted servers, the application consults the `readOnlyHint` and `idempotentHint` annotations, which can help a client decide whether retrying is safe.